The build of a recipe-planning service fails with "cannot find symbol". Its developer added Java code that passes a cook's request to a Claude Managed Agents (beta) session, a run of an agent in an environment. She guessed the imports, placing them in `com.anthropic.models.beta.sessions` next to `SessionCreateParams`.

User messages are sent to a session as events, and the Java SDK keeps the classes for this one level deeper. Both `EventSendParams` and `BetaManagedAgentsUserMessageEventParams` are imported from the `com.anthropic.models.beta.sessions.events` package:

```java
import com.anthropic.models.beta.sessions.events.BetaManagedAgentsUserMessageEventParams;
import com.anthropic.models.beta.sessions.events.EventSendParams;

client.beta().sessions().events().send(session.id(), EventSendParams.builder()
    .addEvent(BetaManagedAgentsUserMessageEventParams.builder()
        .addTextContent("Plan five weeknight dinners")
        .build())
    .build());
```

`BetaManagedAgentsUserMessageEventParams` builds the message itself. `EventSendParams` wraps that message for the `send` call, which also takes the session ID. Correcting the two import lines fixes her compile error.